**Q: Could someone give me a working curl for looking up a telemetry destination on api.anthropic.com?**

**A:** Set `DESTINATION_ID` to the destination's `tdst_...` ID and `ANTHROPIC_API_KEY` to your key, then run:

```bash
curl https://api.anthropic.com/v1/organizations/telemetry_destinations/$DESTINATION_ID \
    -H 'anthropic-version: 2026-10-21' \
    -H "Authorization: Bearer $ANTHROPIC_API_KEY"
```

This is the Claude API's Retrieve a Telemetry Destination request. The key travels as a bearer token in the `Authorization` header. The reply is a `TelemetryDestination` object with the OpenTelemetry destination's configuration, state, and latest delivery results. This form is for the Claude API at `api.anthropic.com`; Claude Platform on AWS and Google Cloud (Anthropic managed) use different hosts and credentials for the same operation.